A payroll administrator at a landscaping firm keeps finding mistakes only after a pay run has closed. He wants something that catches problems earlier, but he does not want software changing anyone's pay without his approval.

The isolved People Cloud listing in the Claude marketplace describes a feature for payroll teams called The Guardian. According to the listing, The Guardian analyzes every payroll run in real time and flags potential errors before the run closes, which addresses his timing problem. It also prepares fixes for administrator approval.

On his second concern, the listing states: "Nothing commits without sign-off." The Guardian's part is to analyze, flag and prepare, and the decision to apply a fix stays with an administrator. Capabilities of the isolved People Cloud connector vary based on the organization's isolved configuration and enabled services.